To look at a turn's tool output in Ruby before Claude does, use the gap between one step of the loop and the following request. Anthropic's Ruby SDK tool runner, a beta helper that executes Claude's tool calls, supplies no dedicated method for fetching results. Stepping it with `runner.next_message` runs the requested tools and appends what they produced as a message with the user role. That message is the last element of `runner.params[:messages]`.

```ruby
runner.next_message
last = runner.params[:messages].last
puts last[:content] if last && last[:role] == :user
```